**Q: We're rolling out Claude in Slack to about forty people. Does each of them have to install something?**

They don't. With Claude Tag, available on Team and Enterprise plans on Anthropic's first-party service, the setup happens at the organization level: your organization pairs its Slack workspace with its Claude organization. Once setup is complete, an end user hands Claude a task by mentioning `@Claude` in any channel that Claude is in, with nothing to install. By default, anyone in the paired workspace can do this, although an Owner can restrict who is allowed to use Claude.